**Q: Agents can run a while, so I was going to issue refresh tokens to our self-hosted Claude Managed Agents deployment, plus one shared audience for all our MCP servers. Good plan?**

Change both parts. When the deployment trades a workload authorization grant (a JWT that it signs) at your authorization server, issue a short-lived bearer token and no refresh token.

The audience should be narrow as well. The request's `resource` parameter names the MCP server that the token is for, so give each token an audience that only that MCP server accepts. A single audience accepted by all your MCP servers breaks this rule. On its side, each MCP server checks the audience before it acts on a request.